PrivCo Data is a plugin listed in the Claude marketplace, and its subject is PrivCo private-company intelligence. The plugin pairs two kinds of material. One is a set of 17 MCP (Model Context Protocol) tools that Claude can call to look up PrivCo data. The other is a skill, meaning a set of instructions for Claude, that teaches the filter semantics of those tools and the workflows for using them. Its marketplace listing carries an "Add to Claude" link.